**What changed in the `claude-api` skill that ships with Claude Code 2.1.271?**

Two things were updated in the bundled `claude-api` skill in Claude Code 2.1.271. The first concerns streaming custom tools: the skill now enables `eager_input_streaming` on them. The second concerns Managed Agents: for work that is deliverable-shaped, the skill now starts the work with `user.define_outcome`. Each update has its own scope, with `eager_input_streaming` tied to custom tools that stream and `user.define_outcome` tied to Managed Agents work shaped around a deliverable.